**Q: My RAG retriever finds the right chunk but ranks it too low. How do I add a second pass that re-sorts results?**

That second pass is called reranking. The Claude Cookbook guide "Enhancing RAG with contextual retrieval" (September 13, 2024) does it in Python in two steps. It first over-retrieves, asking its contextual vector database (`db`, a `ContextualVectorDB`) for ten times the `k` results needed. Cohere's `rerank-english-v3.0` model then scores those candidates and returns the top `k`. A 0.1-second sleep after each call handles rate limiting.

```python
import os
import time
import cohere

co = cohere.Client(os.getenv("COHERE_API_KEY"))

semantic_results = db.search(query, k=k * 10)
documents = [
    f"{res['metadata']['original_content']}\n\nContext: {res['metadata']['contextualized_content']}"
    for res in semantic_results
]
rerank_response = co.rerank(
    model="rerank-english-v3.0", query=query, documents=documents, top_n=k
)
time.sleep(0.1)  # Rate limiting
```

For ten final results, Cohere sees 100 candidates.